**Q: I've used the Managed Agents API for a while. With the Terraform agent resource, I don't need to add `managed-agents-2026-04-01` to the beta header myself, right?**

Right. For the `anthropic_beta_agent` resource in the Anthropic Terraform provider, `managed-agents-2026-04-01` is always sent in the `anthropic-beta` header. The resource's optional `betas` argument, a list of strings, is for additional values. Whatever you list there goes into the `anthropic-beta` header on top of `managed-agents-2026-04-01` and on top of the `betas` configured on the provider itself, so the header draws from three places. If the `betas` list is the only thing you change, Terraform updates the resource in place.